# How to Create the Claude Application and Configure SAML in Microsoft Entra ID

These steps set up SAML single sign-on (SSO) for Claude with Microsoft Entra ID on a Team plan, an Enterprise plan, or a Console organization. Keep the WorkOS setup flow, which is found in Claude's Identity and access settings, open while you work.

**Create the application**

1. In the Entra Admin Center, go to **Enterprise applications → New application**. The label "Enterprise applications" is Microsoft's name for any app you integrate, and it has no connection to your Claude plan type.
2. Search the gallery for "Claude" and select it if it is available.
3. If it isn't available, choose **Create your own application** and name it "Claude". Select **Integrate any other application you don't find in the gallery**, then click "Create."

**Configure SAML**

4. In the new application, click **Single sign-on → SAML**.
5. Fill in **Basic SAML Configuration** with three values. The **Identifier (Entity ID)** and the **Reply URL (ACS URL)** both come from the WorkOS setup flow. The **Sign-on URL** is https://claude.ai/login.
6. Open **Attributes & Claims** and confirm that the email claim sends `user.mail`. If you will use a different attribute for SCIM provisioning, send that same attribute here.
7. Download the **Federation Metadata XML** from Entra, and upload it in the WorkOS setup flow when you are prompted for it.

Values travel in both directions during this procedure. The Entity ID and Reply URL go from the WorkOS setup flow into Entra, and the metadata file goes from Entra back to the flow.